**Code authoring and tool use as reasons to like Claude**

Code authoring and tool use were the two capabilities one customer singled out when explaining its liking for the Claude family of models, calling them "particularly impressive." The same speaker said the models had "consistently topped the leaderboards." These words come from Stephen O'Brien, Product lead at the workflow automation company Tines, as quoted in Anthropic's Tines case study.